**A teammate tagged her chat, then moved it into a project. Now the usage there shows no `tags.claude_apps` value. Shouldn't the chat's tag carry over?**

Not if the project had no value for that tag. In the Usage and Cost Analytics API (beta, header `analytics-usage-cost-2026-08-24`), `tags.claude_apps` reports chat and session tags, and usage in a project lacking a value for the tag falls into the `null` rows. This holds even when the chat or session had a value before it moved into the project.

A related case also produces `null`: usage that took place in a project but has no project recorded. Both kinds of row are expected, whether or not the tag is required.